`extend/structured-output.md` is the recipe in the anthropics/agent-sdk-workshop repository that covers getting machine-readable JSON output instead of prose. It sits in the `extend/` directory of Anthropic's Agent SDK workshop next to recipes for adding tools, sub-agents and breakouts and for connecting a real API. As with its neighbors, it builds on what the guided demo and the breakouts already showed.